**Three tracing choices, two places to make them (Claude API, C#)**

Recording content, disabling spans and labeling a conversation are three OpenTelemetry choices in the Anthropic C# SDK. The first two are made when the client is constructed, in the object initializer of `AnthropicClient`, through the `OpenTelemetry` property. The third is made afterward on an existing client: `WithOptions` returns a client to call through, with the ID stored in `OpenTelemetryRequest`.

```csharp
// At construction
AnthropicClient recording = new()
{
    OpenTelemetry = new() { Traces = new() { ContentMode = OpenTelemetryContentMode.Content } },
};
AnthropicClient quietClient = new() { OpenTelemetry = false };

// On an existing client
var conversation = recording.WithOptions(options => options with
{
    OpenTelemetryRequest = new() { ConversationId = "conv_42" },
});
```